**Q: Zoom Cobrowse masking: hide by default, or hide only the exceptions?**

Hide by default. The partner-built Zoom plugin's co-browsing guide, in the GitHub repository anthropics/knowledge-work-plugins, calls this selective masking: mask by default, unmask only if needed, and use the `.pii-mask` class liberally. Masking hides a field's contents from the support agent who is viewing the customer's browser through the Zoom Cobrowse SDK.

The class is one of the CSS selectors listed in the guide's masking settings:

```javascript
const settings = {
  piiMask: {
    maskType: "custom_input",
    maskCssSelectors: ".pii-mask, .sensitive, [data-private]",
    maskHTMLAttributes: "data-private=true"
  }
};
```

According to the guide, any field with the `.pii-mask` class gets masked.